Only one type of multiagent orchestration works for Claude Managed Agents on Amazon Bedrock, and it is `coordinator`. Any other type in an update produces a 400 error. An orchestration setup cannot be edited in part, because the new configuration takes the place of the old one as a whole. Null removes it, and an update that says nothing about it leaves it alone. The setting is the `multiagent` parameter of the beta Update Agent endpoint, `POST /anthropic/v1/agents/{agent_id}`.